**When a transaction chain is flagged as suspicious**

Any one of three conditions sets `suspicious_patterns` to true in the MongoDB Atlas fraud-review recipe for Claude Managed Agents in the Claude Cookbook: money flowing back to the seed account as a recipient (`circular_flow`), at least 5 transfers with amounts below 1000 (`layering`), or a chain of 3 or more transactions (`network_size`). The count of distinct accounts, `unique_accounts`, is reported alongside them but does not affect the flag. These signals are computed from the `chain` array that `$graphLookup` produces, by this Python function:

```python
def summarize_ring(graph_doc: dict, *, seed_account: str) -> dict:
```